A technical writer wants to polish the boilerplate a bot adds to pull requests, perhaps with a sentence like "this should resolve the crash." In the Sentry autofix quickstart in anthropics/claude-quickstarts, that edit would break a design rule. The host links a pull request to its Sentry issue with one line that carries the issue's short ID:

```
Fixes SHOP-1A.
```

`hasClosingReference` in `src/github.ts` mirrors Sentry's parser (`src/sentry/utils/groupreference.py` in getsentry/sentry) and GitHub's keyword rule. Sentry's reference span runs through plain words and newlines until it reaches punctuation. For that reason, text the host writes into a pull request uses the verbs fix, close and resolve exactly once, in `Fixes <SHORT-ID>.`, and that line ends with a period.